**Q: Newbie here. What does "fan out, then verify" mean in the Claude orchestration mode example?**

It names a two-wave pattern in the Python example for the Claude API. Wave one is the fan-out: subtasks run as parallel subagents. When that wave has completed, wave two starts verifiers, which are subagents launched through the same code path but given an adversarial job. Their prompt opens like this:

```python
"Adversarially verify the subagent result below: try to REFUTE it. Re-derive the "
"claims yourself with bash rather than trusting the result, and look for evidence "
"that contradicts them. Default to refuted if uncertain. Call report_findings with "
"summary 'refuted: <why>' or 'confirmed: <why>', citing the file:line or command "
"output that decided it.\n\n"
```

A verifier rebuilds each claim from the underlying material, and it is told to choose refuted when unsure. The orchestrator, meaning the main loop's model, receives each original result alongside its verdict and weighs the two together.